**Q: My habit is to work everything out with Claude in a DM, then paste the result into the team channel. Any downside in Claude Tag?**

There is one when colleagues need to see or continue the work. In a Claude Tag direct message (DM), nobody else can add what they know, correct Claude's answer, or pick up the task while you're away. Pasting the result into a channel afterward doesn't fully fix this, because any correction then happens where Claude does not learn from it. For work the team should see, check, or carry on, ask Claude in a channel from the start. Keep the DM for questions and tasks that belong only to you.